An operations manager customizing his firm's weekly deal slide is tempted to enlarge the company logos, and he also needs to know where the image files are kept.

The logo guidelines in S&P Global's funding-digest skill answer both questions. Logos are saved to this path:

```
/home/claude/logos/[company-name].png
```

Every file is a 128×128 PNG with a transparent background. On the slide, logos are displayed 0.35"–0.5" tall, because the skill treats them as accents, not focal points; the key takeaways are the centerpiece.

The guidelines also say never to mix logo styles randomly. The skill produces two kinds: brand icons from the `simple-icons` package and fallback circles in gray (`BDBDBD`) with a white initial. If most companies resolve to brand icons, the few fallbacks should blend in naturally.